Tomás is a graduate student on Claude's Free plan. His roommate, who pays for Max, had Claude build a downloadable spreadsheet, and Tomás assumes he would have to upgrade and sit at a laptop to get the same thing.

He doesn't need to do either. The capability his roommate used is code execution and file creation, which lets Claude run code to make Excel, PowerPoint, Word and PDF files in a conversation. It is available to all Claude users, across the Free, Pro, Max, Ultra, Team and Enterprise plans. It works on three surfaces: Claude on the web, Claude Desktop and Claude Mobile. Tomás can ask for his spreadsheet on his Free account, from his browser, the desktop app or his phone.